**Showing users what Claude is about to do**

A person approving a tool call needs to see its details, and a Claude Agent SDK application can display them from the tool's parameters. For `Bash`, those are `command`, `description` and `timeout`. A `Write` call has `file_path` and `content`, an `Edit` call has `file_path`, `old_string` and `new_string`, and a `Read` call has `file_path`, `offset` and `limit`. All of these tool-specific fields are found in the `input` object, the second argument of the `canUseTool` callback, named `input_data` in this Python fragment:

```python
if tool_name == "Bash":
    print(f"Command: {input_data.get('command')}")
```